A small vendor of spreadsheet add-ins has Claude explain briefly why each ticket went to the formula experts, the licensing desk or the installers. The developer, who built the router on the Claude API, counts how often agents click "show reason" and treats that as proof of quality. Clicks say nothing about whether the reasons are any good.

An explainability score measures that directly. It evaluates the quality and relevance of Claude's explanations for its routing decisions, and the scores come from human raters. The raters grade explanations on a scale, with 1–5 as one example. On that scale the suggested goal for Claude ticket routing is an average of 4 or higher. The developer can pull a batch of routed tickets, ask a few agents to grade each explanation, and average the results.